**How many PDFs can the PDF.net plugin for Claude combine at once, and what other file operations does it cover?**

The merge limit is 20: the PDF.net plugin for Claude can merge up to 20 PDFs, according to its listing in the Claude marketplace. Going the other direction, it splits a PDF by page range, so a long file can be divided at the pages you choose. It also compresses PDFs. For conversion, the listing names three target formats, which are Word, Excel and PowerPoint. All of these operations are requested from a Claude chat once pdf.net is connected.